**I'm new to tool use with Claude, and I'd rather not maintain JSON Schema by hand next to the functions it describes. Can the SDK build it from my code?**

Yes, if you use the Tool Runner, a beta feature of the Claude SDKs. It generates each tool's schema automatically, and what it reads depends on the language:

- Python: function signatures
- TypeScript: Zod schemas
- Java: annotated classes
- Go: `jsonschema` struct tags
- Ruby: `BaseTool` subclasses

A Python developer therefore writes a function and the schema comes from its signature, while a Go developer tags the fields of a struct. In these five languages the Tool Runner produces the schema that you would otherwise write out as raw JSON for the Claude API.